A contract C++ programmer has two weeks to add chat, recording and polls to a client's Windows meeting app. She worries that each feature will mean learning a separate way of working.

The Zoom plugin for Claude addresses this worry. It sits under `partner-built/zoom-plugin` in Anthropic's knowledge-work-plugins GitHub repository, and it includes a Windows Meeting SDK concept guide titled "SDK Architecture Pattern: The Universal Implementation Formula". The guide says the Zoom Windows Meeting SDK follows one consistent architectural pattern that applies to every feature. By its account, a developer who understands that pattern can implement any feature just by reading the `.h` header files.

Her plan follows from that claim. She learns the pattern once: get the feature's controller, implement its event listener interface, then register the listener and call the controller's methods. For each new feature, she opens its header file to find the exact names.